Someone opening the Claude desktop app for the first time can follow a five-step sequence meant to fill about ten minutes. After switching to the Claude Cowork tab, the user hands Claude some material, states the desired outcome, picks a real and familiar task, and has Claude put questions to them before any work begins. Anthropic's growth marketing lead Austin Lau recommended this order for newcomers to Claude Cowork in June 2026.